Error handling for local session transcripts in the Claude Compliance API needs to separate one 400 from the rest. Local sessions run on users' machines, and a page of a very large one can be too large to read. Checking `error.type` finds `invalid_request_error`, the same as for a bad parameter, and matching on message wording is fragile because it might change. No endpoint other than `GET /v1/compliance/apps/sessions/local/{session_id}/messages` produces this case, and the test for it is `error.details.error_code` equal to `transcript_page_read_limit_exceeded`.